A pharmacology flashcard service wants real numbers before it changes its retry code. Its requests read 100,000 tokens of textbook material from Claude Opus 5.5's cache. When one is refused, the service retries on Claude Opus 4.8, where the prompt has the same count.

Fallback credit, the Claude Platform beta enabled with `fallback-credit-2026-07-01`, decides how those cached tokens are billed through a token carried by the refusal. In USD:

| Retry on Claude Opus 4.8 | Billed as | Rate per million | Cost |
| --- | --- | --- | --- |
| With the token | Cache reads | $0.50 | $0.05 |
| Without a token | 5-minute cache writes | $6.25 | $0.625 |

These amounts cover the 100,000 cached tokens only, and the rest of the retry is billed at usual model prices. Another fallback model has different figures, since cache read prices vary by model.